**When Google Cloud refuses a Claude request for lack of permission**

Suppose you were just granted `roles/claude.user` and your request to Claude Models on Google Cloud (Anthropic managed) is still refused. Fresh grants and freshly enabled services may need a moment before they take effect, so a short wait and a second attempt can be enough. Before waiting, confirm that your account holds `roles/claude.user` or `roles/claude.admin` on the project, and that `claude.googleapis.com` appears among its enabled services:

```bash
gcloud services list --enabled --project=my-project-id
```

Google Cloud signals this kind of refusal with HTTP 403.